**An extraction tool for article metadata**

Beatriz edits a trade newsletter and copies the title, author and main subjects of each article into an index by hand. Her developer suggests letting Claude on Amazon Bedrock do it in a fixed format.

Tool-based structured output fits: the developer defines a tool whose inputs are exactly those fields, and Claude calls it with the extracted values. The `article_details` tool below, written in Python, has two string fields and one array of strings, and all three are required.

```python
article_details_schema = {
    "toolSpec": {
        "name": "article_details",
        "description": "Extracts key information from an article",
        "inputSchema": {
            "json": {
                "type": "object",
                "properties": {
                    "title": {
                        "type": "string",
                        "description": "The title of the article"
                    },
                    "author": {
                        "type": "string",
                        "description": "The author's name"
                    },
                    "topics": {
                        "type": "array",
                        "items": {"type": "string"},
                        "description": "List of key topics mentioned"
                    }
                },
                "required": ["title", "author", "topics"]
            }
        }
    }
}
```

Beatriz's index is then filled from the arguments of Claude's tool call.